# Five Mistaken Assumptions About the Plugins API

**"Any Anthropic organization can call it."** The Plugins API serves Claude Enterprise organizations only. It is unavailable to Claude Platform (Claude Console) organizations and to organizations that have HIPAA readiness enabled.

**"It is only a read-only catalog."** Inventory is one of six uses. The API also publishes plugins and new versions from your pipelines, chooses the version members are served, controls who can use each plugin, downloads plugin files for review, and checks a Git marketplace before it is connected.

**"Access to a plugin is all or nothing for the company."** For an organization-owned plugin, an installation setting can cover the whole organization or a single group. `POST /v1/organizations/plugins/{plugin_id}/installation_settings/{target}` sets either kind, and `GET /v1/organizations/plugins/{plugin_id}/installation_settings` reads back who can use the plugin.

**"Undoing a group's setting means deleting the plugin."** A narrower call exists. `DELETE /v1/organizations/plugins/{plugin_id}/installation_settings/{target}` removes the organization-wide setting or one group's setting.

**"A marketplace can be evaluated only once it is connected."** Validation is designed to come first. Two endpoints check marketplace content before connection:

```http
POST /v1/organizations/plugin_marketplaces/validate_repository
POST /v1/organizations/plugin_marketplaces/validate_archive
```

Neither path contains a `{marketplace_id}`. Both use `POST`, yet an Enterprise Admin API key with the `read:plugins` scope is also granted marketplace validation, so a review job can run these checks without `write:plugins`. The act of connecting the marketplace to its repository is done afterward in claude.ai.